Bug backlogs, routine fixes and parallel development work are the jobs that Anthropic put forward for a feature in which a user gives Claude several coding tasks from the browser. The tasks execute on Anthropic-managed cloud infrastructure. Anthropic announced this feature under the name Claude Code on the web, and it now goes by the name cloud sessions.